A homework tutoring app keeps its own conversation list around the tool runner of the `anthropic` Python SDK. After each turn it saves only the reply's text, since that is all the student sees. The developer is upgrading to 1.x, where the client-side `compaction_control` argument is removed, and is turning on the server-side replacement:

```python
runner = client.beta.messages.tool_runner(
    ...,
    betas=["compact-2026-01-12"],
    context_management={"edits": [{"type": "compact_20260112", "trigger": {"type": "input_tokens", "value": 100_000}}]},
)
```

This beta feature, server-side compaction, puts compaction blocks in a message's content. A loop around the runner that rebuilds `messages` itself must therefore append the full `message.content`, compaction blocks included. The tutor's text-only habit would drop those blocks. The developer changes the loop so that the history receives `message.content` whole, and pulls out the text separately for display to the student.